Midway through an AI trial, a chief financial officer asks the legal team for evidence that it is working. Anthropic's adoption roadmap in "Claude for the legal industry" addresses this in Phase 2, the pilot, when champions (the pilot's lead users) run real workflows with real matter data and measure success against criteria defined in advance. Time saved is a common metric, tracked as the team's cycle time on the pilot job before and after Claude. A second measure is how often a lawyer keeps Claude's draft without a meaningful rewrite. The guide says the two criteria together help assess whether the pilot is working, so the team's report to the CFO would show both the change in cycle time and how often drafts were kept.